**Q: My agent's script calls a weather API that needs a key. I figured I'd paste the key into the system prompt or a mounted file. Does Claude Managed Agents offer something better?**

Yes. Store the key as an `environment_variable` credential in a vault. That is the credential type Claude Managed Agents uses for API keys a job depends on.

The real value is substituted at egress, when the request leaves the sandbox. Inside the sandbox, the agent and its scripts see only a placeholder, so inspecting the variable there shows the placeholder and not your key. That is expected behavior.

Also make sure the weather API's host is reachable under the environment's networking choice. With `limited` networking, that means listing it in `allowed_hosts`.